A freelance consultant whose client does its GEO work in Jasper has a review meeting coming up. She prepares her notes in Claude and wonders whether analyses, recommendations and trends from that work have any connection to it.

The Jasper plugin, listed in the Claude Marketplace on claude.com, includes four tools with GEO in their names: get-jasper-geo-analyses, get-jasper-geo-run, get-jasper-geo-recommendations and get-jasper-geo-trends. They make up four of the plugin's 12 tools. The listing also says that the plugin brings agents for GEO and multi-language translation into Claude, and the tool list includes get-jasper-agents and run-jasper-agent. She can get the plugin by following the "Add to Claude" link on its page at https://claude.com/marketplace/plugins/jasper.